Claude Desktop on third-party (3P) and standard Claude Desktop are the two deployment modes that a person can move between on one device. Standard Claude Desktop is the mode in which users sign in to claude.ai. The switch happens inside a single OS user account, so the same person on the same operating system login can use either mode. An administrator can remove this choice by restricting the device to one deployment mode, and switching stays available unless that restriction is in place.